**Field reference: `event_start` and `event_delta` in Claude Managed Agents**

These two events make up a live preview, the incremental view of an event that the model is still producing. They appear on a stream connection that has opted in to previews.

```json
{"type": "event_start", "event": {"type": "agent.message", "id": "sevt_01abc..."}}
{"type": "event_delta", "event_id": "sevt_01abc...", "delta": {"type": "content_delta", "index": 0, "content": {"type": "text", "text": "Here is the summary"}}}
```

| Field | Meaning |
| --- | --- |
| `event_start.event.type` | Type of the upcoming event |
| `event_start.event.id` | `id` of the upcoming event |
| `event_delta.event_id` | `id` of the event being previewed |
| `event_delta.delta.index` | Second part of the buffer key `(event_id, index)` |
| `event_delta.delta.content.text` | The next piece of text |

**Fields that are absent.** Neither event has its own `id`, and neither has a `processed_at`. The only identifier in them is borrowed from the event that they preview. In the sample, `sevt_01abc...` appears in the start event and in every delta, and it is also the `id` of the buffered event, the finished one emitted after the model request completes.

**What follows an `event_start`.** The previewed type decides this. For `agent.message`, deltas with incremental text come next. For `agent.thinking`, no deltas are sent at all, so the start event simply means that thinking has begun. The buffered `agent.thinking` that concludes the preview is also without thinking content, which makes the pair a progress signal only.

**Position in a normal turn.** Both preview events fall after `session.status_running` and `span.model_request_start`, and before the buffered `agent.message` and `span.model_request_end`. After an error or an interrupt the buffered event may be missing, so `span.model_request_end` is the cue to close an open preview.